A travel-booking site traces its web application with OpenTelemetry and expects the itinerary agent's tool activity to show up in the same backend. The web requests arrive, but nothing about the agent's tool calls does. The agent's containers run separately, behind a firewall.

With Claude Managed Agents (beta) in a self-hosted sandbox, tool spans are produced by the SDK environment worker (Python, TypeScript or Go), the process that executes tools on your infrastructure. It emits them once two conditions hold:

- A tracer provider is registered in the worker's own process. Registration in the web application is a different process and does not meet this condition.
- The sandbox can reach the tracing backend. Network egress from a self-hosted sandbox is whatever your VPC or firewall allows, so the site has to permit that route.

With both in place, tool spans appear under one `anthropic.environment.work` span per work item.